**Q: I'm a new designer and heard that Canva's design people use Claude around user testing. What do they actually do with it?**

Two uses are described in Anthropic's customer story about Canva. In design prototyping, Canva's designers use Claude to simulate and iterate user testing of Canva templates. Claude's part is to populate the templates with content taken from screenshots. In component building, Canva teams use Claude to build interactive components that can be tested with real users, and they do so without developer resources. The first use is a simulation of user testing, while the second produces something that actual users can try.